**`!` shell lines and piped arguments**

`!` shell lines in Claude Code skills and commands were handled differently after version 2.1.348, released December 15, 2026. In `claude -p` and piped runs, a `!` line that used piped arguments was left for Claude to run whenever those arguments went beyond one plain word. The advice that came with the change was to pass arguments you trust in the prompt instead of piping them.